**Default protection for saved logins in Claude's browser tasks**

Saved logins for Claude's browser tasks, the beta feature that lets Claude's cloud browser sign in to a site with a stored login, come with two defaults. First, each saved password is locked with the user's passkey. Second, the user approves every sign-in. Anthropic stated both defaults in the Claude changelog entry of Dec 18, 2026, which also describes an alternative setting for a login, called "Always allow."